**Access and guidance under one listing**

Two needs come up for most products that work with Claude: Claude must be able to reach the product, and it should use the product as intended. The first is met by an MCP connector and the second by skills, and a Claude plugin bundles both so that people get them from a single listing. Skills can be unnecessary when the connector offers only a few tools whose names are clear enough for Claude to use unguided.